A user may ask about a particular pricing page, article, README or documentation section without supplying a link. Claude then has a specific target but no address to retrieve. Handling this case on Claude Platform takes two tools together: the web search tool, which lets Claude find where the named page lives, and the web fetch tool, which then pulls in its content. Fetching a resource that was named without a URL depends on web search also being turned on.